What sort of edit happened, where in the request, and which code probably made it? These questions arise when earlier `thinking` blocks fail the Claude API's preserved-thinking prefix check, which confirms that the preceding conversation was not altered. The sort of edit comes from the `pattern` word and its `kind`, used by both the diagnosis header and `prefix_diff.py`. The location comes from the attribution line that `prefix_diff.py` prints, and the suspect code from the heuristic lead that `--scan` reports. Repairs append to the request instead of editing it when possible, though trimming or compacting history on the client keeps the thinking only under the `compact-2026-09-04` beta.